`Schema is too complex for compilation.` is what a print-shop developer sees after extending the job-ticket schema she sends to Claude Haiku 5.5. Many fields, such as copies and paper size, can be left out because her backend fills in the usual values.

She is using structured outputs, the Claude Platform feature that compiles a JSON schema into a grammar constraining Claude's output. On Claude Mythos Preview and models numbered 5.5 or lower, each optional parameter roughly doubles a portion of that grammar's state space. When this message appears, or a request reaches the limit of 24 optional parameters, make parameters `required` where possible.

Fields that always have a reasonable default are good candidates. She can require them and have Claude provide the default explicitly:

```json
{
  "type": "object",
  "properties": {
    "copies": { "type": "integer" },
    "paper_size": { "type": "string" }
  },
  "required": ["copies", "paper_size"],
  "additionalProperties": false
}
```